A software company dominates its market, and a smaller rival has sued over that dominance. The associate defending the company believes customers simply prefer its product and wants to see where that argument fits. The element templates of the claim-chart skill in Anthropic's claude-for-legal repository list four baseline elements for Sherman Act § 2 monopolization: possession of monopoly power in the relevant market, willful acquisition or maintenance of that power, antitrust injury, and damages.

His argument belongs under the second element. The template distinguishes willful acquisition or maintenance from "growth or development as a consequence of a superior product, business acumen, or historic accident." Evidence that the company grew through a better product goes there, while evidence about the market and the company's power in it goes under the first. He confirms this baseline list against the controlling pattern instruction or statute before mapping.